Passing null as the key is not the same as passing nothing to the Claude API client in C#. A developer might write the key assignment from an optional variable and expect an `ant auth login` profile to cover the gap, yet the assignment alone stops the Anthropic SDK's client from reading the profile. Profile users therefore leave the property untouched. For injected keys, `Environment.GetEnvironmentVariable("MY_API_KEY") ?? throw new Exception("MY_API_KEY is not set")` raises an exception instead of handing over null. The property in question is `AnthropicClient.ApiKey`.